Claude Science seat entitlement exists at the level of the whole organization, with no equivalent for an individual RBAC (role-based access control) group. A Claude Enterprise organization that calls `GET /v1/organizations/analytics/summaries` (Get Activity Summaries, `read:analytics` scope) with `filter[]=rbac_group_id:{id}` therefore receives null for the entitlement count. If the organization's per-product breakdown is not enabled, the key does not appear in the response. Both behaviors belong to the field `science_entitled_user_count`.